Hana added up thirty daily user counts for one Claude skill and got more users than her company has employees, because someone active on ten days was counted ten times. The Claude API's beta endpoint `GET /v1/organizations/analytics/skills` (Claude Enterprise plan, `read:analytics` scope) avoids this in rollup mode, which a request enables by sending `starting_date`.

In rollup mode, addable counters are summed across days, but a distinct count is never summed where summing could double-count. Depending on the field, the range value of a distinct count is one of four things: recomputed exactly over the window, approximate with typical error under 2%, null, or an exact per-day sum. The last case applies to creation-event counts, whose per-day values cannot overlap. Each field's own description says which applies, and Hana's code should handle null values.